**How stacked marketplace lists resolve duplicates in Claude Desktop 3P**

When one plugin marketplace shows up in more than one list that a user receives, the earliest list supplies its settings, and a different **Ref** doesn't make it a separate marketplace. The order starts with the top-ranked permission policy that sets **Plugin marketplaces**, continues through lower-ranked policies that opt in, and ends with the organization-wide list. In the Enterprise Admin Console, the opt-in is the **Also include the organization’s marketplaces** checkbox, and this stacking happens only when that top policy has it selected.